Setup of Workload Identity Federation (WIF) for GitHub Actions splits into a GitHub half and an Anthropic half. WIF lets a workflow exchange GitHub's OpenID Connect (OIDC) identity token for a short-lived Anthropic access token for the Claude API.

On the GitHub side, the workflow grants the `id-token: write` permission and writes its OIDC token to a file. On the Anthropic side, you register a federation issuer for GitHub, create a service account, and create a federation rule that determines which workflow runs can authenticate.